**Q: I'm the tenant administrator for several organizations in Claude for Government. Owners keep telling me a setup step is "waiting on" me. Is there a single view for this, or do I have to hunt through them one by one?**

There is a single view. The tenant Readiness page shows every organization's checklist in one place, and you can clear the steps that wait on you from there.

What the owners are seeing is the label **Waiting on your tenant admin** on their own organization's Readiness page, which lists what the organization needs before members can use Claude. A typical case is the **Raise the organization's spend cap** check, because only a tenant administrator can change caps.